**Reading the web and updating records in the same job**

A task that gathers webpages and then changes records combines outsider-written text with real power, and Claude Managed Agents (beta) offers three ways to structure it. The action can be reduced to one operation that your application validates and authenticates, which is a narrow custom tool. A person can approve each use of the powerful tool, which is `always_ask`. Or web reading and record changing can go to different agents in one multiagent session, directed by a third; they still share the sandbox, its files and vault credentials. That last arrangement is the split into lead, fetcher and writer.